**Exit code 137 on macOS, 134 on Linux, or an unlisted code from the Claude Code installer**

Exit code 137 on macOS and exit code 134 on Linux have no specific fix when the Claude Code install script reports `Installation was killed before it could finish`. The same goes for any code other than those with known remedies, which are 137 on Linux, 134 on macOS, 132, 129, 130 and 143. In these cases, open a GitHub issue at https://github.com/anthropics/claude-code/issues. Include your operating system and the full installer output.